**`${user_config.*}` in shell-form plugin commands (Claude Code 2.1.207)**

`${user_config.*}` placeholders began to be rejected in shell-form commands with Claude Code 2.1.207, released July 11, 2026, as a shell-injection fix. The rejection covered plugin hooks, plugin monitors and MCP headersHelper. The replacement depends on the component:

- Hooks use exec form, meaning an `args` array, or `$CLAUDE_PLUGIN_OPTION_<KEY>`.
- Monitors and headersHelper read the value inside the script, from a config file or from the server's `env` block.